**Can I mix things with `handleItem()` in TypeScript, passing the work secret in code and leaving the rest to env vars?**

Yes. `handleItem()` on `EnvironmentWorker`, which serves one already claimed work item for self-hosted Managed Agents (beta), treats its four values separately. Whichever you leave out is read from the matching environment variable:

| TypeScript | Python | Go | Fallback |
| --- | --- | --- | --- |
| `workId` | `work_id` | `WorkID` | `ANTHROPIC_WORK_ID` |
| `sessionId` | `session_id` | `SessionID` | `ANTHROPIC_SESSION_ID` |
| `environmentId` | `environment_id` | `EnvironmentID` | `ANTHROPIC_ENVIRONMENT_ID` |
| `workSecret` | `work_secret` | `WorkSecret` | `ANTHROPIC_WORK_SECRET` |

The method is `handle_item()` in Python and `HandleItem()` in Go. Your split makes sense under `ant beta:worker poll --on-work`: that poller gives your script the first three variables but does not set `ANTHROPIC_WORK_SECRET`, so supplying the secret is up to you.